`/mnt/session/outputs/` is the output directory for a session in Claude Managed Agents, as shown in Anthropic's "Ship Your First Managed Agent" workshop. Anything the agent writes under that path comes back through the Files API, so it can be downloaded. The workshop relies on this in Part 4, where the agent builds a postmortem PDF in its cloud container and a download button appears under the dashboard chat.